**Q: If I add QuickDesign as a plugin inside Claude Code, that's everything I need and I can skip npm entirely, yes?**

No, npm is still required. The QuickDesign Claude Code plugin distributes the skill but does not bundle the `quickdesign` binary; the README says leaving out node binaries keeps the plugin's distribution lean. Actual generation needs that binary on your PATH, and it ships through npm.

Start by running these two commands inside Claude Code to add the marketplace and install the plugin:

```text
/plugin marketplace add ottasilver/quickdesign-cli
/plugin install quickdesign@quickdesign
```

Then install the binary:

```bash
npm install -g @quickdesign/cli
```

Node.js 18.17 or later is required for this route, as it is for the plain npm install.